Because Claude's answers can contain mistakes, Anthropic recommends two checks on the figures it reports about a person's accounts: asking Claude which transactions make up a number, and confirming important figures with the bank. That guidance applies to Personal Finance in Claude, a feature for understanding one's money that isn't designed to give investment advice.